A coder at a multi-state pathology lab is assembling each state's Medicaid rules for laboratory billing and keeps finding no document with "lab" in its title. According to `STATES.md`, the state Medicaid policy scrape checklist in the fraud-detection skill of Anthropic's anthropics/healthcare repository, many programs publish no such document.

The checklist notes no standalone Lab manual for Utah, Montana, Vermont or the District of Columbia. New Mexico has no standalone Lab rule among its NMAC 8.3xx Program Rules, and Nebraska has no standalone Lab chapter in Title 471 NAC.

For two states the checklist says where lab policy is kept. South Carolina covers it inside the Physicians manual. Oregon, whose policy is the set of administrative rules in OAR Chapter 410, covers it inside Division 130 Medical-Surgical. The coder can go straight to those two documents.